**What the "HIPAA-configured organizations" error does and doesn't establish**

"The requested features are not available for HIPAA-configured organizations" begins the message of a `400` error that the Claude API can return to a HIPAA-enabled organization. When it appears, the features that it names aren't eligible under HIPAA readiness. When it doesn't appear, nothing is established: a request can succeed without proving that the Business Associate Agreement (BAA) covers the features used. The error therefore shouldn't be relied on to catch uncovered features. Check what the BAA covers before sending protected health information (PHI).